**Q: Everything I've heard about child safety for AI apps is about blocking and filtering. Does teaching the kids themselves count for anything in Anthropic's view?**

It does. Anthropic's guidelines for organizations that let minors directly interact with products incorporating its API(s) include educational resources and guidance among the example safety measures. The purpose is to teach minors safe and responsible use of the product. An organization may offer this material as one of the additional safety features it tailors to its own use case. Education sits on the same list as age verification systems, content moderation and filtering, and monitoring and reporting mechanisms, and that list of examples is not exhaustive.